**`claude plugin details` and `claude plugin install` in Claude Code 2.1.139**

`claude plugin details` is a command added in Claude Code 2.1.139. Given a plugin's name, it shows that plugin's component inventory and its projected per-session token cost.

```bash
claude plugin details <name>
```

The install command was changed in the same version. It auto-refreshes the marketplace and retries before it reports a plugin as not found.

```bash
claude plugin install <name>@<marketplace>
```